**Q: Can I bundle a file import and a follow-up query into a single BigQuery job? I assumed one configuration could hold both.**

It cannot. The bigquery-api skill in Anthropic's claude-tag-plugins repository says a BigQuery job sets exactly one of `configuration.query`, `.load`, `.extract` or `.copy`, so the import and the query are separate jobs.

The import is a `load` job, which ingests data from GCS into a table. Its key fields are `sourceUris` (a list of `gs://...` URIs), `destinationTable`, `sourceFormat`, `schema`, `autodetect`, `writeDisposition`, `skipLeadingRows` and `fieldDelimiter`. The `sourceFormat` value is one of `CSV`, `NEWLINE_DELIMITED_JSON`, `PARQUET`, `AVRO` or `ORC`.